Before relying on automatic handover after a refusal, confirm your model and platform. The Fable models claude-fable-5, claude-fable-5-1 and claude-fable-5-2 qualify, as do claude-mythos-5-1 and claude-mythos-5-2, claude-sonnet-5-5 and claude-sonnet-5-6, and claude-opus-5, claude-opus-5-5 and claude-opus-5-6. Both Claude Models on Google Cloud (Anthropic managed) and the Claude API offer the capability with beta status. It is called server-side fallback, and `server-side-fallback-2026-07-01` is the beta header that goes with it.